A solo advisor has just opened her own practice and hasn't linked any portfolio software yet. A client with private-fund holdings is coming in tomorrow, and she worries that an automated prep document will simply stall.

The `alts-brief` skill in Anthropic's Claude for Financial Advisors plugin is written to fail gracefully here. It reads the liquid side of a household from Orion Connect, Addepar or Envestnet. If the reads for all three return `NOT CONNECTED`, Claude is told to say so and then offer the manual fallback: paste, upload, or skip. It continues to the brief, with the liquid figures and the IPS (investment policy statement) figures marked "— pending [source]". That marker means nothing has answered for the figure yet, and [source] names what would supply it. The advisor still gets a document, with the gaps labeled.